A data journalist sees a number attached to a large Polymarket purchase and needs to explain to his editor what went into it. He cannot print a rating without saying what it measures.

The number is Polywhaler's trade score, available through the Polywhaler plugin for Claude. It runs from 0 to 100 and reads one Polymarket buy. Polywhaler names five things that it considers:

- how large a stake the buy puts on long odds
- the kind of market
- the buy's share of the market's volume
- the wallet's age
- the timing

For his article, he can describe the score as a reading of that single purchase on those five points. Polywhaler adds that the score is an algorithmic estimate from public trading activity, that it is about the buy and not the trader, and that a high score is not evidence of insider trading.